A head of brand at a logistics company has dozens of salespeople making their own pitch decks with Claude. She wants them all working from the same look, and she doesn't want anyone changing the shared fonts and colors on a whim.

Claude Design, the beta Anthropic product for producing decks, pages and other visuals with Claude, has a control for this. It can generate a design system, meaning a reusable set of components and styles built from a company's brand files, which Claude then builds with and checks its output against. Users can keep more than one such system. For larger teams, according to Anthropic product designer Nate Parrott's July 24, 2026 article, an admin can approve one standard system and lock down edits. The brand lead would have her admin approve the company's system as the standard and then lock it.